Dmitri, a technical writer, fetched a how-to article from his team's workspace and got its properties but none of its paragraphs. That is expected behavior. As the notion-api skill in the anthropics/claude-tag-plugins repository describes it, the Notion API's `GET /pages/{id}` returns a page's metadata and properties, not its body. The body is made of blocks, so Dmitri reads it through block children, which `GET /blocks/{id}/children` lists.

If he wants only some of the page's properties rather than all of them, the page endpoint takes a `filter_properties` query parameter, repeated once for each property he selects:

```
GET /pages/{id}?filter_properties=PROPERTY_ID&filter_properties=PROPERTY_ID
```

That parameter narrows the properties to a subset; the text of the article still comes from the block children.